# How to turn a written procedure into a flowchart with Claude

A long procedure document is hard to consult in the middle of real work. Claude can convert one into a visual flowchart, working with you in conversation to map its decision points, its alternative paths and the way volume is distributed across them. Your team then sees the whole process in one view.

**Step 1: Have the procedure as a file.** The one required piece of context is the procedure document itself, such as a PDF. Claude reads it to find the structure, the decision points and the flow logic that the diagram must show.

**Step 2: Upload it.** Click the (+) button in the chat bar and browse to the file, or drag the file and drop it into the chat box area.

**Step 3: Explain what the team needs to see.** Describe the document and the problem. You might say that it is an onboarding playbook nobody can navigate in real time, and that customers take different paths depending on data quality, integration capability, resources and deployment readiness.

**Step 4: Name the diagram type and the design.** The prompt can set both. Claude Academy's example prompt ends this way:

```
Create a Sankey flow diagram with organic curved paths. Make it
screenshot-worthy with professional, bold typography and a natural color
palette. Enable interactive zoom and pan with smooth Bezier curves. Apply
Tufte-level information design.
```

A Sankey flow diagram draws each path as a band whose width represents volume.

**Step 5: Review the result.** Walk through the flow with your team, then tell Claude which decision points need adjusting and which edge cases to add.